The card `Claude Code on <host> couldn't sign in to your model provider` appears in Claude Desktop SSH remote sessions. Earlier versions ended the title with `to AWS`. It has two meanings: Claude Code got no working credentials from the AWS or Google sign-in on the remote host, or the provider refused the request. The fix has three steps:

1. In a terminal on the host, check that the AWS profile or Google credentials file exists and has permission for the provider.
2. Sign in to AWS or Google on the host again.
3. Have the user select **Try again**.